**Organization-wide sharing** is a toggle in **Organization settings > Artifacts**. It applies to Claude Tag artifacts, the web pages that sessions publish from Slack. Channel members with a Claude account in the organization can share such a page with other people in the organization, and with the whole organization unless an Owner turns this toggle off. Turning it off doesn't stop a member from sharing the page with another channel that they and Claude are both in, public channels included.